# Timeline: A Slash Command From Testing to Updates

The stages below trace a distributed Claude Code slash command through the testing and maintenance guidance in `marketplace-considerations.md`, a reference of the plugin-dev plugin's command-development skill in the anthropics/claude-plugins-official repository.

**Before release.** The author works through a checklist with five headings: Functionality, User Experience, Distribution, Quality and Support. Under Functionality, the command has to run on macOS, Linux and Windows (WSL), every argument is tested, error cases are handled and edge cases are covered.

**During a beta.** The command announces its status in the frontmatter, as the template does:

```markdown
---
description: Beta command (v0.9.0)
---
```

Its body cautions that features may change, reports version, stability, support and feedback status (0.9.0, Experimental, Limited and Encouraged in the example), and lists known limitations. Placeholder subcommands let testers report issues, suggest features or join the beta testers.

**Through ongoing releases.** The suggested cadence ships patches as needed, minor versions monthly, and major versions annually or as needed.

**When a newer version exists.** An update-aware command checks the latest version, if that is available, against its own:

```bash
if [ "$CURRENT_VERSION" != "$LATEST_VERSION" ]; then
```

A mismatch produces a notice with the new version, the current version, a list of what's new, a link to release notes and the command `/plugin update plugin-name`. After showing the notice, the command carries on with its normal work.